Sometimes the model built to estimate a job points to a less expensive way of making the part. Such an idea stays inside the plant: it is kept off anything the customer receives and written only on the internal cost sheet. Claude for Manufacturing's rfq-to-quote skill, which produces both a customer quote and an internal sheet, puts it under `cost_down_proposals`.